**In Anthropic's sample TypeScript MCP search tool, the text output is JSON unless the caller asks for something else, correct?**

No, the default is Markdown. The Node/TypeScript guide in Anthropic's mcp-builder skill (v1 of `@modelcontextprotocol/sdk`) gives its sample tool a `response_format` parameter backed by a TypeScript enum and validated with Zod's `z.nativeEnum`:

```typescript
enum ResponseFormat {
  MARKDOWN = "markdown",
  JSON = "json"
}

response_format: z.nativeEnum(ResponseFormat)
  .default(ResponseFormat.MARKDOWN)
  .describe("Output format: 'markdown' for human-readable or 'json' for machine-readable")
```

The value 'markdown' is for human-readable output and 'json' is for machine-readable output. A caller who leaves the parameter out gets `ResponseFormat.MARKDOWN`, so JSON text has to be requested explicitly.